**Q: One of my MCP servers has lots of tools, and their descriptions eat context in my main Claude Code conversation even though only one subagent uses them. How do I fix that?**

Move the server's definition out of `.mcp.json` and write it inline in that subagent's `mcpServers` frontmatter field. Defined there, the server stays out of the main conversation completely, so its tool descriptions take up no context in it. The inline entry uses the same schema as a `.mcp.json` server entry, keyed by the server name. Claude Code connects the server when the subagent starts, subject to the trust rule for the agent file's folder, and disconnects it when the last agent using it finishes.